Lucía builds prototypes in one scratch repository where she reviews every change herself. There she wants Claude to edit files without asking, while her other projects keep their usual behavior.

Claude Code supports a per-project starting permission mode. She sets `permissions.defaultMode` in the project's `.claude/settings.json`, and every terminal session she starts in that project begins in that mode. `acceptEdits` allows reads, file edits, and common filesystem commands without a prompt:

```json
{
  "permissions": {
    "defaultMode": "acceptEdits"
  }
}
```

Two limits apply. Terminal sessions honor every value in this file except `auto` and `bypassPermissions`, so putting either there doesn't take effect. The VS Code extension doesn't read project settings for the starting permission mode at all, so conversations Lucía starts in the extension are unaffected by this file.